Signing in with Claude starts with setting up the OAuth app, the product's registration with Anthropic, for sign-in. After that, there are two routes: people can sign up from the developer's connector, or they can sign in from the developer's product. Opening the app to any Claude user takes one more step, which is publishing it for review. The feature is part of Claude Platform OAuth, a beta service that might not be suitable for production use.